Smaller requests and a shorter wait before a response begins, a measure called time to first token, are the two gains Anthropic describes for long conversations and agent loops on the Claude API. Both come from sending just the new messages each turn. The feature that works this way is called message threads, and Anthropic's changelog entry of November 2, 2026 introduced it as a public beta.